Data that is entirely optional for operating a Model Context Protocol (MCP) server is marked with 0, meaning "least important." Data that is effectively required is marked with 1, meaning "most important," so the higher number signals greater importance. In the 2026-07-28 MCP schema, this number is the `priority` field of `Annotations`, and it may be omitted.

```json
{ "priority": 0 }
```